Settings > Design systems is where Claude users manage their design systems, the saved sets of colors, typography, components, and layout patterns that Claude applies to new designs and decks. The feature is in beta on Pro, Max, Team, and Enterprise plans. Enterprise admins have an extra control: they can reserve three actions for specific users, namely publishing design systems, setting the organization default, and deleting design systems.